**`user_preferences`: what the Compliance API route returns**

The `user_preferences` route of the Claude Compliance API, `GET /v1/compliance/organizations/{org_uuid}/user_preferences`, reports the instructions that current members of a single organization have saved for Claude. Two settings are covered. **Instructions for Claude** in claude.ai arrives as `conversation_preferences`, and **Global instructions** in Cowork arrives as `cowork_global_instructions`. The route is in beta and works only for Claude Enterprise organizations. Its scope is `read:compliance_user_data` rather than `read:compliance_org_data`, and a Compliance Access Key missing that user-data scope receives 403 Forbidden.